**Linking a Claude Code reply to the message that caused it**

An application built on the TypeScript Agent SDK often needs to know which of its messages a reply belongs to. The first step happens at send time: give the `SDKUserMessage` a value in its optional `uuid` field. A message sent without one gets no echo, leaving nothing to compare. Claude Code then repeats that identifier on the turn's `SDKResultMessage` and on some reply frames, in a field named `user_message_uuid`. Comparing that value with the identifiers you stored shows which message the turn answered.